**Q: The private key our self-hosted Claude Managed Agents servers use to sign agent tokens got exposed. Do I rotate the usual way and let the old key age out?**

No. Keeping the old key published is for planned changes only. For a leaked agent identity signing key, act right away:

- Publish a key set that contains a new key and nothing else.
- Clear the cache of the web host that serves your public keys.
- Restart every server with the new key.

Make sure the leaked key is not listed in the `published_key_files` setting. Then check the logs: each server should report the new key's ID as `signing_key_id`. The receiving MCP servers and gateways need attention too, because they accept the leaked key until they obtain the new set.